Whether a TRES Finance ledger overstates or understates an asset relative to the blockchain can be read from the sign of one number. Subtracting `historicalBalance` from `calculatedBalance` gives a result above zero when the ledger holds more than on-chain, and below zero when it holds less. That difference, `calculatedBalance − historicalBalance`, is the `gap` field returned by the `reconciliation` query, as explained in the `tres-recon-gaps` skill of the TRES Finance plugin for Claude Code.